**Would answering 403 be a reasonable way to block a prompt from my Inference hooks server?**

It won't register as a block. Any non-200 status, including a redirect, is a webhook failure, and so are timeouts, an unreachable endpoint, and response bodies that are unparseable or oversized. A webhook failure is never converted into a deny. Your Claude Enterprise organization's failure handling setting takes over and determines whether the request or file is blocked or goes through with no inspection, so the prompt you meant to stop might proceed.

To block it, have your AI security server return HTTP 200 with a deny verdict:

```json
{
  "action": "deny",
  "deny_reason": "Remove the blocked content and try again."
}
```